**Changing only what was meant to change**

An edit can hit the wrong spot when the search text occurs twice, and a file can be altered unintentionally when unchecked values are acted on. Three practices address such problems. Validate every input before using it. Confirm that each text replacement matches one location and no more. Handle errors gracefully, for instance by returning a `tool_result` with `"is_error": true` and the message "Error: No match found for replacement. Please check your text and try again." These practices apply to implementations of the Claude API text editor tool, `str_replace_based_edit_tool`, with the matching rule covering its `str_replace` command.